**Plugin components in chat, Cowork, and Claude Code**

A Claude plugin can hold skills, commands, MCP connectors, and agents, and support for these parts differs by app. In chat, you can use the plugin's skills, commands, and connectors. Cowork and Claude Code also run the plugin's agents, which are the components that Claude delegates parts of a task to.